**Tool reference: the FlitIQ plugin for Claude**

FlitIQ — FMCSA Carrier Intelligence, a plugin in the Claude marketplace for looking up U.S. motor carriers, provides seven tools. The table sets each tool name beside the data category or action in the plugin's listing that the name corresponds to.

| Tool | Corresponding data or action |
|---|---|
| `flitiq_search_carrier` | Carrier lookup and carrier identity |
| `flitiq_get_safety` | CSA BASIC scores |
| `flitiq_get_insurance` | Real insurance carrier names and policy detail (BIPD primary/excess, cargo, trust) |
| `flitiq_get_inspections` | Recent inspections |
| `flitiq_get_crashes` | Recent crashes |
| `flitiq_get_authority` | Per-docket operating authority |
| `flitiq_save_carrier` | Saving a carrier to the FlitIQ pipeline |

Every name begins with the prefix `flitiq_`. One tool is named with the verb `search`, five with `get`, and one with `save`.

**Saving carriers.** FlitIQ Pro and Team subscribers can save carriers to their FlitIQ pipeline directly from a Claude conversation. Among the seven tools, `flitiq_save_carrier` is the one whose name refers to that action.

**Scope limit.** The listing states the boundary in one sentence: "Per-carrier lookups only — no bulk export or list-all-carriers operation." The identity, safety, insurance, inspection, crash, and authority data is therefore retrieved for individual carriers. The plugin does not export records in bulk, and it has no operation that returns a list of all carriers.